**If Anthropic bills our customers directly under linked billing, what per-customer usage can our platform see?**

A third-party platform using linked billing on the Claude Platform can see three things for each linked customer: the request count, the token usage and the models used. Linked billing is the beta feature, introduced on November 17, 2026, in which a customer links its Claude Platform organization to a platform and Anthropic bills the customer for Claude API usage. The per-customer figures are available in two places. You can view them in Console, or you can retrieve them programmatically with the Usage and Cost Analytics API, which is also in beta.